# Troubleshooting: code-review recall dropped after moving to Claude Sonnet 5

**Symptom.** A code-review harness (the prompts and pipeline around the model) was tuned for an earlier Claude model. After the switch to Claude Sonnet 5, evals show lower recall, meaning a smaller share of known bugs gets reported. Precision, the share of reports that are correct, has gone up.

**Likely cause.** This pattern usually comes from the harness and is probably not a capability regression. Underlying bug-finding ability has improved in Claude Sonnet 5, yet measured recall can still fall. Search the review prompt for phrases such as "only report high-severity issues," "be conservative," or "don't nitpick." Claude Sonnet 5 might obey them more faithfully than earlier models did. It might examine the code just as thoroughly, spot the bugs, and then withhold whatever it judges to be under your bar, most often the lower-severity bugs.

**Fix.** Replace the restrictive wording with the recommended coverage prompt:

```text
Report every issue you find, including ones you are uncertain about or consider low-severity. Do not filter for importance or confidence at this stage - a separate verification step will do that. Your goal here is coverage: it is better to surface a finding that later gets filtered out than to silently drop a real bug. For each finding, include your confidence level and an estimated severity so a downstream filter can rank them.
```

**Check.** Run the revised prompt on a subset of your evals or test cases and keep iterating there. The numbers to watch are recall and F1, the score that combines precision and recall; they confirm whether the new wording produced a gain.